Cost per completed task is the number to compare when deciding how to make a Claude agent cheaper. Two adjustments are worth testing against it: reducing the effort level, and switching to one of the lower-cost models, Claude Sonnet 5.6 or Claude Haiku 5.5. Both are second steps. For most workloads, Anthropic advises beginning on Claude Opus 5.6 and trying the cheaper configurations afterward.